**A worker on AWS or Google Cloud proves its identity with cloud credentials**

Whichever cloud platform carries your Claude Managed Agents (beta) traffic also supplies the credentials for the self-hosted worker, the process that claims sessions and executes tools on your side. Claude Platform on AWS takes AWS IAM (SigV4) or an API key generated in the AWS Console, and Claude Models on Google Cloud (Anthropic managed) takes Google Cloud credentials. The credential that neither platform accepts for the worker is the environment key generated in the Claude Console.